Nathan Baschez, founder of the AI-powered writing platform Lex, described Claude's output as more natural and human-like. Anthropic's case study of Lex quotes him: "Claude is like a sage editor. Its tone and personality give its answers a smarter, more human vibe. It feels less bullet point-y and less robot-generated." Lex had experimented with various large language models before choosing Claude.